To show a streaming Claude reply in a web page without an API key in the browser and without designing your own wire format, let the TypeScript SDK relay the stream. Text deltas through `.on("text")` and the complete message through `finalMessage()` both work client-side. The server returns `new Response(stream.toReadableStream())`, and the browser rebuilds the stream with `MessageStream.fromReadableStream(res.body!)`.

```typescript
// Server
const stream = client.messages.stream({
  model: "claude-opus-5-6",
  max_tokens: 64000,
  messages: [{ role: "user", content: "Hello" }],
});
return new Response(stream.toReadableStream());
```

```typescript
// Browser, given the response res
import { MessageStream } from "@anthropic-ai/sdk/lib/MessageStream";
const relayed = MessageStream.fromReadableStream(res.body!);
```